**Asking Claude to work harder in one Slack thread**

An operations manager uses Claude in Slack for many quick questions. Today one thread concerns a tangled billing discrepancy, and she wants Claude to put more work into it. Her habit so far has been to add "please think very carefully" to every message.

Claude Tag has a direct control for this. In the Claude Code 2.1.352 release (December 17, 2026), Claude Tag gained effort control in Slack: mentioning Claude with `!effort` and a level sets how hard it works in that thread. She mentions Claude in the billing thread and includes:

```
!effort xhigh
```

Here `xhigh` is the level. The command sets the effort for the thread in which she sends it, so she uses it in the billing discussion itself.